"Where do we set the API version?" asks a new engineer on a fitness coaching app. She has searched the whole repository for a date string, hoping to change it to `2026-10-21`, and found nothing. The app calls Claude through one of Anthropic's SDKs, the official client libraries for the Claude API.

The library itself supplies the version. Requests made through an Anthropic SDK use the API version that was current when that SDK's major version was released. To reach `2026-10-21`, she upgrades to the first major version for her language that uses it: Python 2.0.0, TypeScript 1.0.0, C# 13.0.0, Go 2.0.0, Java 3.0.0, PHP 1.0.0 or Ruby 2.0.0.

She releases the upgrade together with her breaking-change fixes. One exception applies: calls to a model numbered 4.6 or lower on Amazon Bedrock stay on their current SDK version.